**Does the plain refusal retry loop apply with Resumable Messages?**

*Question:* I've long used a simple loop that resends a refused Claude API request to the next model in a list. Some of my requests now turn on Resumable Messages. I can reuse the loop unchanged, right?

**Answer:** Not for those requests. If a request that comes back with `stop_reason: "refusal"` had Resumable Messages turned on, follow the dedicated procedure, "Refusals and fallback with Resumable Messages", in place of the plain loop.

The deciding factor is the refused request itself. When it enables Resumable Messages, use that separate procedure. When it doesn't, the ordinary pattern remains the one to use: send the same request to each model in order, for example `claude-haiku-5-5` then `claude-sonnet-5-5`, until one doesn't refuse.